**Q: My Windows app using the Zoom Video SDK fails the moment it tries to join a session. I suspect the token has expired. Am I looking in the right place?**

Yes, that is one of the causes to check. The fast decision tree in the partner-built Zoom plugin's Video SDK Windows preflight runbook (anthropics/knowledge-work-plugins) says that a join which fails immediately points to an invalid or expired token, or to a session field mismatch. The token in question is the session JWT token that your backend generates. If the token turns out to be valid, check the session fields, which the runbook names as `sessionName`, `userName` and role type, and which must be resolved before join.